**Decision guide: what should you bring to Claude first?**

Claude, Anthropic's AI assistant, opens with an empty box, and filling that box is easier once you know what you want to do. Claude 101, the Claude Academy course presented by Anthropic's education team, offers a set of example tasks. Find the situation closest to yours and use it as a starting goal.

- **If a work project has too many priorities,** use Claude to pull in data from your team's tools so you can see what comes first and narrow the scope.
- **If part of a project refuses to make sense,** have Claude create visualizations and work through the difficult part with them.
- **If today's inbox is in the way,** ask Claude to help sort out what matters in it.
- **If you are moving across the country,** build a timeline for the move with Claude.
- **If your household is full of picky eaters,** plan a week of dinners that will satisfy them.
- **If you are trying to ace a challenging class,** get personalized help with it.
- **If you have a dream of starting a business,** work with Claude to find a business idea.

You may have a goal and still be unsure how to pursue it with Claude. Collaborating with Claude is something you can learn, and Claude 101 exists to teach it. The course covers what Claude is, what it can do and how to work with it, either directly in Claude or in the tools you already use.